**Q: My understanding is that Zoom Scribe handles recorded files and RTMS handles live meetings. Have I got that the right way round?**

You have. The Scribe troubleshooting guide in the partner-built Zoom plugin (anthropics/knowledge-work-plugins) routes file/storage transcription to `scribe` and live meeting media to `rtms`.

The guide treats crossing those lines as a sign that the wrong product was chosen. Trying to use Scribe for live in-meeting media is one symptom, and trying to use RTMS for offline archive transcription is the other. For example, a backlog of stored recordings belongs with Scribe, while media from a meeting in progress belongs with RTMS.